**I never set `autoPort`. Port's busy. What does Claude Desktop do?**

Usually your server gets the next free port, the same result as `"autoPort": true` in `.claude/launch.json`, the Code tab's preview server configuration. There is one exception. The server stays stopped when all three of these conditions are true together:

1. An `npm`, `yarn`, `pnpm`, or `bun` script starts the server.
2. That script hardcodes your preferred port, or Claude can't inspect the script.
3. The port isn't passed in `runtimeArgs`, the array of arguments for the start command.

If any one of them is false, the server moves to the next free port. Versions before Claude Desktop v2.37337.0 behave differently: Claude asks whether the server needs that exact port and saves your answer in `launch.json`.